**QuickDesign connector added in claude.ai, but no tools showing. Fix?**

Remove the connector and add it again. The QuickDesign skill's MCP troubleshooting guide names a stale connector cache as the likely reason that tools are missing after you connect. A connector here is the claude.ai entry that points at QuickDesign's remote MCP server, and once it works, the `quickdesign_*` tools are available from any new chat. To re-add it, open your profile in claude.ai, go to Settings, then Connectors, click "Add custom connector", and paste this URL:

```
https://app.quickdesign.io/api/mcp
```

Leave authentication on OAuth, the default, and click Allow on the QuickDesign consent screen.